Amara's children's-story generator on Claude Opus 4.5 tunes randomness for livelier plots and requires a call to a character-sheet tool on every request. Now she wants Claude to plan each story with a fixed reasoning allowance.

On Claude Opus 4.5 that means extended thinking, thinking type `"enabled"` with `budget_tokens`. It's deprecated, but this model has no adaptive thinking. Turning it on affects both of her habits. `tool_choice` supports only `auto` and `none` with extended thinking, so she sets `auto` to keep the character-sheet tool usable, or `none` for requests that shouldn't call tools.

Her randomness settings need review too: `temperature`, `top_p`, and `top_k` are limited while thinking is on. The Sampling parameters part of Claude Platform's Thinking configuration documentation gives those limits, and she should check her values against it.